The cost dashboard for a tabletop role-playing game bot shows some requests using zero tokens. They are the requests in which the bot condenses a long campaign into a summary, and the dashboard reads `input_tokens` and `output_tokens` from the top level of `usage`.

Those requests use on-demand compaction, the Claude API beta (`compact-2026-09-04`) in which a Messages API request with the `compaction` parameter returns a summary block in place of a reply. Because Claude generated no reply, both top-level token fields are zero. The work was still billed, and its tokens appear in `usage.iterations` as the `compaction` entry.

To fix the dashboard, change what it adds up. For a campaign's true consumption, sum across `usage.iterations` and stop relying on the top-level fields, which miss the summarization call.